A custom authorization service that replaces the built-in roles on a self-hosted Claude Managed Agents server turns off scheduled deployments, the feature that runs agents at set times. With such a service in place the feature is unavailable, and any scheduled deployments that already exist stop running. No alert announces that they have stopped. Recurring work then has to come from outside the server: set up a scheduler such as cron and have it start each session.